**Which federation rules can an OAuth token archive?**

Q: I've got an `org:admin` OAuth token and a long list of federation rules to clean up. Will the token work on every one of them?

A: Not necessarily. Check each rule's `oauth_scope` field first. With an OAuth token, the Claude API lets you manage federation rules, archiving included, whose `oauth_scope` is one of these two values:

- `workspace:developer`
- `workspace:inference`

For a rule with any other scope, you may need a Console session instead. In practice, send the rules with those two scopes through `POST /v1/organizations/federation_rules/{federation_rule_id}/archive` in your script, and set the others aside as ones that might have to be handled while signed in to the Console.